# Six terms to learn when arriving at Claude Managed Agents

Claude Managed Agents is in beta (header `managed-agents-2026-04-01`). Each entry below defines a term and relates it to the Claude Agent SDK where a counterpart exists. Code is Python.

**Agent version.** The server persists an agent and produces a new version each time an update changes it. A session can be pinned to a specific one, and changing the pin promotes or rolls back without a deploy.

**Environment.** A resource created separately from the agent. A session names both:

```python
environment = client.beta.environments.create(
    name="weather-env",
    config={
        "type": "cloud",
        "networking": {"type": "limited", "allow_package_managers": True},
    },
)
session = client.beta.sessions.create(
    agent={"type": "agent", "id": agent.id, "version": agent.version},
    environment_id=environment.id,
)
```

This one is a cloud environment whose networking is limited but permits package managers.

**Agent toolset.** The entry `{"type": "agent_toolset_20260401"}` turns on the built-in tools. They match the Agent SDK's built-in tools, but their target is `/workspace` in the session sandbox, not your own filesystem.

**Session resource.** A file uploaded or mounted for a session. Resources replace the local paths that the SDK accepted in `cwd` and `add_dirs` (`additionalDirectories` in TypeScript).

**Vault.** The place MCP credentials come from, supplied on the session. The MCP servers themselves are declared on the agent, so the SDK's single `mcp_servers` setting (`mcpServers` in TypeScript), which covered configuration and authentication together, splits in two.

**Custom tool.** A tool declared on the agent as `{"type": "custom", ...}` whose function executes in your process. The Agent SDK invoked `@tool` (TypeScript: `tool()`) functions automatically. Here your client reads the `agent.custom_tool_use` event and sends the result itself.

Amazon Bedrock users should read Claude Managed Agents for Amazon Bedrock first, since parts of this migration guidance don't apply there as written.